**So with srt's seccomp filter active, a sandboxed Linux process can't use a Unix socket in any way?**

That goes too far. The seccomp syscall filter in Anthropic Sandbox Runtime (srt) blocks the creation of Unix domain sockets, and it has a stated limitation: it does not prevent operations on Unix socket file descriptors that the process inherited from a parent process or that were passed to it via `SCM_RIGHTS`. A process that obtains a descriptor in either way is not stopped by the filter from operating on it. The srt README's position is that, for most sandboxing scenarios, blocking socket creation is sufficient to prevent unauthorized inter-process communication (IPC).